A bookkeeping startup runs a spreadsheet-cleanup agent on Claude Managed Agents. Customers upload messy ledgers, and the frontend developer wants a one-line readout of what the agent is doing. She searches the agent's configuration for a place to put `"display": "titles"` and finds none.

That setting belongs to thinking titles, a beta feature that streams short status lines while Claude thinks. Thinking titles are available only on the Messages API. A Managed Agents agent has no `thinking` field, so it has no display setting to change.

For the cleanup agent, session events are the way to follow progress, and the readout should be built on them. If the startup also makes direct Messages API calls, those calls can get titles by streaming, setting `thinking.display` to `"titles"`, and sending the `thinking-display-titles-2026-12-01` beta.